While reading Terraform output at a travel agency, cloud administrator Lucía sees an ARN next to a memory store and assumes it points to an IAM role. It does not. In the `anthropic_beta_bedrock_memory_stores` data source of the Anthropic Terraform provider, which is in public beta, an item's `resource_arn` is the ARN of the memory store itself. It never changes, so the value she records today stays the same for that store. It can also be missing: `resource_arn` is null for a store that was created without one. Her configuration should allow for that case, for example by skipping the nulls.

```hcl
data "anthropic_beta_bedrock_memory_stores" "stores" {}

output "store_arns" {
  value = [
    for s in data.anthropic_beta_bedrock_memory_stores.stores.items :
    s.resource_arn if s.resource_arn != null
  ]
}
```